While testing a data-pipeline repair agent on Claude Managed Agents, a developer keeps a throwaway script open to print events and push replies. The session sometimes sits waiting for permission to use a tool, and the script has no way to answer.

The `ant` CLI replaces that script. Version 1.32.0 added `ant beta:sessions connect`, which attaches your terminal to a Managed Agents session. Once attached, the developer can follow the session live, send messages to it, and allow or deny tool calls that are waiting for approval.

A browser view is available too. Passing `--web` to `ant beta:sessions connect` serves the Claude Console's session viewer locally and opens the session there instead of in the terminal. If the command is missing, the developer should check whether the installed CLI is older than 1.32.0.